A request diff from a bicycle-shop support bot shows three changes between turns: escalated chats move from Claude Haiku 5.5 to Claude Opus 5.5, the `cache_control` markers sit in new places, and the `tools` array comes out in another order. The developer files three bugs against lost reasoning.

As prefix edits, all three can be closed. The preserved-thinking prefix check requires the system prompt, the set of tools and the messages before each `thinking` block to match what its `signature` recorded. `cache_control` markers and reordering `tools` do not change that compared prefix. Neither does a model switch. All are Tier 0 non-edits and stay out of a break report.

One caveat applies to the escalation. A separate model check decides whether the current model can read a block at all, so Tier 0 says only that the switch is not a prefix edit.